Ralph Loop is a plugin for Claude Code that lives at `plugins/ralph-loop` in Anthropic's `claude-plugins-official` GitHub repository. Its README describes it as an "Implementation of the Ralph Wiggum technique for iterative, self-referential AI development loops in Claude Code." In such a loop the agent receives the same prompt repeatedly and builds on the work that it already saved in files.